**Running Claude Security in CI without a repository secret**

Keeping no secret in the repository is the reason Workload identity federation is the recommended way to authenticate, even though the sample workflows show a Claude API key. Teams can also turn to other methods, among them Google Cloud, Bedrock and Foundry, and follow that method's setup in place of creating a key. The recommendation is made in the CI documentation of the Claude Security plugin for Claude Code, for the plugin's GitHub Action.